**Q: My understanding is that whatever Claude fetches gets dumped whole into the context window, so long PDFs are always expensive. Still true?**

Not when the web fetch tool uses dynamic filtering. With it, Claude can write and run code that processes the fetched page or PDF first, keeps the relevant information and discards the rest before anything reaches the context window. Token consumption drops while response quality is maintained.

Two conditions apply. The model must be a Claude 4.6 or later model or Claude Mythos Preview, and the tool version must be `web_fetch_20260209` or later. The basic `web_fetch_20250910` has no filtering. In the Python SDK:

```python
tools=[{"type": "web_fetch_20260318", "name": "web_fetch"}]
```

The filtering runs on the code execution tool, which the API enables automatically, so you don't add it to `tools`.